Before older copies of a widget can be made to disable themselves in Claude, three pieces need to exist: a registered UI resource, a registered tool, and an `App` object, created in TypeScript as shown here.

```ts
import { App } from "@modelcontextprotocol/ext-apps";

const app = new App({ name: "cart-demo", version: "1.0.0" });
```

These are the prerequisites of the MCP App instance supersession pattern, which takes them as given. The SDK Quickstart for `@modelcontextprotocol/ext-apps` is the starting point when any of them is missing.